`https://api.anthropic.com/v1/organizations/analytics/` is the URL prefix shared by the endpoints of the Claude Enterprise Analytics API, which reports engagement, adoption, and cost data for Claude Enterprise organizations. A cURL request to one of these endpoints puts the Analytics API key, created in claude.ai, in the `x-api-key` header. It also includes the `anthropic-version` header.